A middle school science teacher hands Claude a code from her pacing guide and wants the plan to open with the exact wording her students are held to. With the Learning Commons Knowledge Graph connected, Anthropic's `k12-lesson-plan-creation` skill tells Claude to resolve the standard through `find_standard_statement` with the subject set to Science. In this subject the code is a Performance Expectation from the Next Generation Science Standards (NGSS), such as `MS-LS2-3`, `3-LS1-1` or `HS-PS1-1`. The lookup for her code looks like this:

```
find_standard_statement(code="MS-LS2-3", academicSubject="Science")
```

Claude keeps the returned `caseIdentifierUUID` for the later calls and is told to put the statement text in Section 1 of the lesson plan verbatim, exactly as written.